The owner of an internal webhook receiver keeps getting escalations that say only "it's broken and we don't know why." He would rather be told what to check on his own system.

Two fields of the investigation entry in `lessons.md`, the incident log of Anthropic's On-Call Kit, are built for this handoff. "Checked out on paper" lists everything that should make the system work, with each item verified ✅. The template calls this the signature move before declaring a mystery. "Could not verify" says what wasn't confirmed, why, and the exact one-line command the owner should run, under the rule "hand the human a grep, not a mystery."

In the template's example about a silent deploy-status webhook, config, endpoint and permissions all checked out. The unverified item was which identity actually arrives at the receiver, and the entry left the owner a drafted one-line log query.